**Our compaction trigger is already 200K input tokens. Are custom compaction instructions still worth the bother at that level?**

Keep them. In the Claude Messages API, server-side compaction (beta `compact-2026-01-12`) summarizes the history when the conversation hits your trigger, and custom `instructions` on the `compact_20260112` edit tell the summarizer what must survive. How much they help depends on how often compaction fires.

With a low trigger, one question may be compacted several times, and that is where the instructions make the biggest difference. At 200,000 input tokens, the value used in the Claude Cookbook's Python agentic search harness for `claude-sonnet-5-5`, the effect is smaller. Even so, the Cookbook calls them the cheapest insurance in the harness at either setting, because an agent that loses the original question can score zero.